Following an upgrade, one project's spend may be spread over rows whose IDs don't match. The Usage and Cost Analytics API on Claude Platform, in its beta project reports (header `analytics-usage-cost-2026-08-24`), can show one ID that begins with `claude_proj_` and another that begins with `chan_`, which is expected. A developer who needs a name for the second kind should skip Get Chat Project Usage and call Get Project Usage.